A stored OAuth login with no refresh token gets a specific fallback in Claude Code. When a Model Context Protocol (MCP) server rejects such a token with `401 Unauthorized`, Claude Code connects one time without sending the token. If the server answers, its tools work while you are signed out, and the rejected token is deleted. If the server refuses the tokenless connection too, `/mcp`, the command that lists your servers, shows that this one needs authentication.